**Q: Could something at the organization level, outside my code entirely, make every flagged message read in the Safety Cases API return 404?**

It could. Two possible causes apply to the organization as a whole:

* Anthropic hasn't turned on message reads for your organization.
* Your organization no longer has Anthropic's approval to turn off Anthropic Human Review.

Both are questions for your Anthropic account team. Before you contact them, rule out what you can check yourself: compare your requests with the limits on message reads and try again later. On Claude Platform, also confirm that you're sending an access token for flagged messages. If the 404 errors continue on every read, raise these two causes with the account team.